The prompt you write once becomes a set of saved instructions, and Claude follows those instructions as often as you selected. The work takes place in a Cowork session of its own, and you look over the results when they are ready, just as with any other task. That is how Claude Cowork handles a scheduled task, its feature for recurring work on the Pro, Max, Ultra, Team, and Enterprise plans.